**I have the plugin, not a version. Whose `release_notes` do I compare?**

*New to this. My Create a plugin call failed, and I later fetched a plugin with my chosen name. I put a unique string in the release notes, but a plugin can have many versions. Which one counts?*

Use the version that the plugin's `latest_version_id` names. In the Plugins API on Claude Platform, get the plugin, take that ID, read the version, and compare its `release_notes` with the string you uploaded.

This comparison adds to the `created_by` check (an `api_actor` with your key's `api_key_id`), and you need it when you don't know that ID or several runs share the key. If the version's `release_notes` is `null`, treat the plugin as not yours.